Halfway through connecting Amplitude to Claude Tag, a systems administrator named Oksana stops to search for a server address. She assumes she must type in the host that Claude is permitted to contact.

No typing is needed on this route. When she picks **Sign in to Amplitude as Claude**, the connect form displays the MCP server that the sign-in grants access to:

```text
https://mcp.amplitude.com/mcp
```

The form also sets the connector's allowed host to that server for her. Claude reaches Amplitude through this hosted MCP server, which belongs to Amplitude's US data center; organizations that sign in at `app.eu.amplitude.com` use the API key route instead. Oksana's remaining work is to click **Sign in with Amplitude** and sign in as the dedicated Amplitude user created for the connector.